# Reply to a colleague who inherited an agent

You sent me two puzzles about the Claude Managed Agents (beta) definitions you took over, so here are my answers in order.

First, the mismatch. One agent shows a `multiagent` value of type `coordinator`, and the new one you are drafting uses `multiagent_20261001`. Both can be real. `coordinator` is the older type, and an existing agent can still have it. For the new CreateAgent body, write `"type": "multiagent_20261001"` and then any of the optional members `workflows`, `subagents` and `advisor`. Each takes `{"type": "enabled"}` or `{"type": "disabled"}`.

Second, the missing advisor. Your draft looks like this:

```json
{
  "name": "release-planner",
  "model": { "id": "claude-opus-5-6" },
  "multiagent": { "type": "multiagent_20261001" }
}
```

You assumed that all three members would be switched on. Two of them are: `workflows` and `subagents` default to enabled. The `advisor` is the odd one out, because it is disabled unless you say otherwise. When you enable it, you must also give it a `model`.

Keep that advisor setting separate in your mind from the top-level `model`, which every agent requires. You wrote the top-level one as an object, and that is fine. The object has the shape `{id, speed?, effort?, inference_geo?}`, and it is the form to use when you want to set speed, effort or inference geography. If you need none of the three, the bare string `"claude-opus-5-6"` is accepted too and is shorter to read.

The Python and TypeScript SDKs send this body through `client.beta.agents.create`, and they add the `managed-agents-2026-04-01` beta header for you.